**Q: Members have moved off our old "This is a beta tunnel" MCP tunnel and the old connectors are gone. How do I shut down its Helm install?**

Scale the deployment to zero, wait for the gateway pods to be deleted, and then uninstall:

```bash
kubectl -n mcp-tunnel scale deployment/mcp-tunnel --replicas=0
kubectl -n mcp-tunnel wait --for=delete pod --timeout=330s \
  -l app.kubernetes.io/instance=mcp-tunnel,app.kubernetes.io/component=gateway &&
  helm uninstall mcp-tunnel -n mcp-tunnel
```

Repeat this for each install of the old Claude Enterprise tunnel, using that install's own name (`mcp-tunnel` by default). A command naming `mcp-tunnel-3` would act on the replacement install. If the wait times out, check `kubectl -n mcp-tunnel get pods` for a stuck pod before you run the commands again. Installs managed by Argo CD or `kubectl apply` leave out `helm uninstall` and finish removal separately.